Before a vendor call, a bakery's bookkeeper is handed a total for last quarter's flour spending. His habit with any such figure is to dig through attachments and spreadsheets until he finds where it originated, which can eat half an hour. Claude Duet shortens that hunt. It is the research preview of Claude that works in apps he has connected, such as Gmail, Google Drive, and QuickBooks, and it is offered by waitlist on Pro, Max, and Ultra plans.

Whenever Claude Duet gives a number or a summary, it says which email, file, or spreadsheet the information came from. The bookkeeper can open that item and compare. The check is worth making, because Claude Duet can make mistakes such as misreading a thread.